Carmen, a technical writer, wanted to bring a cloud session down to her terminal to finish editing there. Claude Code stopped the teleport, the action that pulls a cloud session into the terminal, with a message and a link:

```text
Couldn't load the history of cloud session session_01HJKLMNOPQRSTUVWXYZ. Check it at https://claude.ai/code/session_01HJKLMNOPQRSTUVWXYZ?from=cli
```

The session itself was found. Claude Code's request for its conversation history is what came back as not found. The link contains her session's ID, so Carmen's first move is to open it and check the session in her browser. If the session opens there, and running the same teleport ends in this message a second time, she should report the problem.